**Get Slack Channel (Claude Tag, Anthropic beta API)**

Get Slack Channel retrieves one Slack channel together with its settings.

```
GET /v1/organizations/claude_tag/slack_channels/{id}
```

By default, `settings` shows what the channel itself stores, and a setting that is null there is not set on the channel and is inherited. Adding `include_inherited=true` changes `settings` to what applies in the channel once the settings levels above it are taken into account. In that mode the request fails with 503 if a settings level could not be read.